Saoirse installed a Claude Code plugin that raises its own alerts, and she wants them forwarded to the same chat script that handles her other alerts, labeled so she knows where they came from.

Her plugin is a mod, meaning a plugin that registers hooks as JavaScript functions that Claude Code calls in its own process. When a mod raises a notification with `$.ui.notify`, the `Notification` hook event fires with the type `plugin_notification`. A matcher on that type routes the alerts to her script:

```json
{
  "hooks": {
    "Notification": [
      {
        "matcher": "plugin_notification",
        "hooks": [
          { "type": "command", "command": "/path/to/forward-to-chat.sh" }
        ]
      }
    ]
  }
}
```

For the label, her script reads `title` from the hook's input. It holds the mod's name unless the mod set a title of its own, so she can't assume it always identifies the mod.